The Phase 3 gate in the `oncall-setup` skill of Anthropic's oncall-kit repository passes when at least 70% of replayed diagnoses are correct (✅) or partially correct (⚠️) and zero are harmful (🚫). The skill tells Claude to present the percentage as a smoke test, not statistics, since with 5–10 held-out incidents one grade swings about 14 points. It calls the per-incident review of every wrong (❌) or harmful grade, with its proposed diff, the real content of the gate. The real quantitative gate, in its words, is the shadow period, "where evidence actually accumulates."